Semantic tool discovery is the technique of matching a natural language query to relevant tools by means of embeddings, which are numeric representations of text meaning. The Claude Cookbook recipe "Tool search with embeddings" (November 24, 2025) implements it client-side in Python, so the application itself performs the search when Claude calls the `tool_search` tool. As a result, Claude can locate the right capability without having seen every available tool upfront.